Rafael administers developer tooling and distributes plugins through managed settings. One team's nightly job started failing its startup check after an update, and another team found an unfamiliar line mixed into the output that their script parses.

Both effects trace to release 0.3.341 of the Claude Agent SDK for TypeScript. It added a line on stderr when a marketplace or plugin from managed settings can't be installed, and apps that merge stderr into stdout will see that line. It also changed `plugin_errors` in the init message to list managed plugins that are missing because they or their marketplace weren't installed, so a check on that field can newly fail.

Rafael reads `plugin_errors` to see which managed plugins are missing. The second team can keep stderr separate from stdout so that its parser doesn't receive the line.